**Shipping a corrected skill to the whole firm**

Amara maintains a proposal-writing plugin for a consulting firm and has just fixed an outdated template in one of its skills. The plugin reaches staff through `org-plugins/`, the system-wide folder that Claude Desktop on 3P loads organization plugins from. She wants to know how to get the fix to everyone without asking them to reinstall.

Rolling out a new version takes two edits by an administrator. First, update the plugin's files in its folder under `org-plugins/`, using the MDM or software-distribution tool that copied them there. Second, change the `version` string in `version.json`, the file in the plugin's folder that triggers updates:

```json
{"version": "1.2.4"}
```

Users get the change at their next launch of Claude Desktop, so a consultant who keeps the app open needs to relaunch it. If a plugin has no `version.json`, Claude Desktop uses the folder's modification time instead.